A commercial manager at an appliance maker hears that an analysis has pinned a wiring defect on a vendor he has bought from for years. He worries that software could act on the accusation before anyone at the company has put a name to it.

The `supplier-escape-to-alternate-source` chain in the Claude for Manufacturing plugin places a checkpoint there. Gate 1 comes after step 2, the root cause step run by `root-cause-capa`, and it requires a named human owner for the supplier-caused determination before that determination acts. The skill's reason is that the determination is a commercially significant claim. It says that a named vendor caused a defect, and it starts a search for an alternate source. Gate 1 is the first of the chain's two approval gates; Gate 2 keeps anything from reaching a supplier unreleased.